Speed and precision at scale for customers, together with reasonable unit economics for the vendor, are the benefits that Vega CTO Eli Rozen attributed to matching pipeline layers with Claude model tiers. Under this arrangement, lighter, faster tiers handle high-volume tasks like summarization and log analysis. The deepest reasoning is reserved for confirmed alerts, where the stakes are highest. This tiering is how the Vega agentic cyber defense platform uses Claude.